# Decision guide: how should an MCP client connect to an MCP server?

In MCP (the Model Context Protocol), the MCP client is the part of your application that talks to MCP servers, the programs that provide tools. The communication method between the two is called the transport. MCP is transport agnostic, so more than one method is available and the choice is yours.

**Will the client and the MCP server run on the same machine?**

If so, you have the most common MCP setup. The two communicate through standard input/output, in both directions. A typical case is an application server that holds the MCP client and talks to a GitHub MCP server running locally.

**Do you want a network connection instead?**

Standard input/output is not the only option. MCP clients and servers can also connect over:

- HTTP
- WebSockets
- various other network protocols

The same application server, for example, can have its MCP client talk both ways with an MCP server for GitHub over WebSockets.

| Situation | Transport |
|---|---|
| Client and MCP server on one machine (most common) | Standard input/output |
| Connection over a network protocol | HTTP, WebSockets or another network protocol |

**Does the choice change the messages?**

It does not. MCP uses standardized message types, such as `ListToolsRequest` and `CallToolRequest`, and these keep the client and the MCP server working together regardless of the transport. Picking WebSockets over standard input/output changes how a message travels, while each component keeps its role.